"Can we call it Brightfern?" a marketing director at a beverage startup asks the company's trademark attorney on a Monday morning. Labels go to the designer soon, and the attorney needs an early read on whether the name is likely to run into existing brands.

The `clearance` skill in IP Legal, an intellectual property plugin in the Claude marketplace, is intended for this moment: when a new mark is proposed, or when someone asks whether a mark is available. It does a first-pass trademark clearance that combines two checks, a knockout check and a similar-marks check.

What comes back is a flag list, not a clearance opinion. The attorney can use the flagged items to decide what deserves closer study, but she should not tell the marketing director that the name is cleared on the strength of this first pass.